Teammates or a new builder may need to see which skill sources a user trusts and how that user wants updates handled. A standalone policy note covering the watched registries and update preferences serves this purpose and can be shared with the team. Claude is told to offer it only when the user didn't upload a registry list, and to do so once the five profile questions are finished. The offer is part of the cold-start-interview skill in the legal-builder-hub plugin of the anthropics/claude-for-legal repository.